**Q: Admin here. A member's laptop was stolen, it was enrolled in Trusted Devices for Claude Code Remote Control, and they can't sign in to Claude. My options?**

Use **Sign out everywhere** in the admin console. It revokes every session and every enrolled device for that member, including the stolen laptop. Because the action covers all of their devices, the member then has to re-enroll the ones they still have, such as their phone.

This is the route for a member who cannot sign in. A member who still has account access can handle it alone: they select **Log out of all devices** at claude.ai/settings/account, sign in again, and remove the device from the **Trusted devices** section if it's still listed.